**Can I pull a client secret back out of a Managed Agents vault through the API? We have CMEK, so I figured our key would let us decrypt it.**

You can't, and your key isn't involved. In Claude Managed Agents (beta), vault credential values, such as client secrets and OAuth tokens, are write-only. API responses never return them.

They are also an exception to customer-managed encryption key (CMEK) coverage on Claude Platform: these values are encrypted with Anthropic's key, while other Managed Agents data, like sessions and agent configurations, is encrypted with yours. Vault credentials remain available to use under CMEK. Because the API won't hand a value back, don't count on the vault as a place to look up a secret later.